**I'm fairly sure Zoom Cobrowse SDK error 1002 means a connection is still in progress and 1017 means a cancellation is in progress. Have I got those the right way round?**

Yes, that matches the names given by the zoom-cobrowse-sdk skill in the partner-built Zoom plugin (anthropics/knowledge-work-plugins on GitHub). Error 1002 is `SESSION_CONNECTING_IN_PROGRESS`, and error 1017 is `SESSION_CANCELING_IN_PROGRESS`. The skill files both under session errors, the category that also holds 1001, 1004, 1011, 1012, 1013, 1015 and 1016. If you match on the constant name, note that the 1017 identifier is spelled `CANCELING`, with a single L. Both codes have entries in the skill's `troubleshooting/error-codes.md` guide.